`parentSettingsBehavior` in an SSH host's Claude Code managed settings determines whether those settings replace the Claude Desktop policy. They do unless the value is `"merge"`, and settings from a policy helper replace the policy either way. Once the policy is replaced, `sshHostSandboxUnavailable` set to `refuse` applies only if settings on the host turn a sandbox on. Server-managed or gateway settings can replace the policy on every host, even one that has no managed settings or whose managed settings set `"merge"`.